**Keeping bulky tool output out of the context window**

A tool that returns several hundred records per call fills Claude's context when it is used through regular tool calling on the Claude API, because the returned data becomes input tokens for the model. The problem is harder when the tool is a third-party API that the developer may not be able to modify. One remedy is to have Claude write code that runs in the Code Execution environment, calls the tool there, and removes the irrelevant parts before the context window receives them. This feature is named Programmatic Tool Calling, or PTC.